Among the guardrails of the `/ip-legal:invention-intake` skill, in the ip-legal plugin of Anthropic's claude-for-legal repository, is an instruction that Claude never say "patentable." The closest wording allowed is "passes the initial screen, warrants further investigation." The skill's reason is that patentability is a conclusion a registered practitioner reaches after a prior-art search and claim construction, while the skill itself is only a first-pass screen of an invention disclosure.